`/v1/memory_stores` is the collection path for memory stores in the Claude Memory Stores beta API, and it accepts two methods:

```
POST /v1/memory_stores
GET  /v1/memory_stores
```

A POST request to this path creates a memory store. A GET request to the same path lists memory stores. Neither call includes a store ID in the URL.